A driving-school lesson-notes app dumps the whole reply from a finished customer approval into one plain text column, to be sorted out later. The parts need different homes.

The code exchange in Linked billing (beta), which lets a customer's Claude organization pay for Claude API requests, returns these values:

- `connection_id` identifies the connection. Keep it with the school's record so the back end can end the connection later.
- `access_token` is the school's own token, separate from the app's service account token. It can bill only this school, for up to 1 hour.
- `refresh_token` gets new access tokens. It appears only if the approval asked for `offline_access`.

Both tokens belong in secret storage. One thing is absent from the reply: it doesn't say which organization the school linked, so no field there can fill an organization-name column.